**Our Linux hosts already have Claude Code managed settings deployed. Do they need anything special for Claude Desktop users to `/resume` sessions saved there over SSH? Provider is Amazon Bedrock.**

Yes. If a host has Claude Code managed settings, they must hold the session to Amazon Bedrock in one of two ways:

* They contain an `allowedProviders` list with only `bedrock` and `mantle`.
* They contain no `allowedProviders` list and set this:

```json
"parentSettingsBehavior": "merge"
```

A list that includes another provider meets neither form. The condition applies only to hosts that have managed settings. Resuming a saved session also requires Claude Desktop 6.28899.6 or later, and a device and a saved session that both use Amazon Bedrock.